The practice profile template of the privacy-legal plugin, part of Anthropic's claude-for-legal repository, has ten sections. In order, they are Who we are, Who's using this, Available integrations, DPA playbook, Privacy policy commitments, PIA house style, DSAR process, Escalation, Seed documents, and Outputs. Here DPA stands for data processing agreement, PIA for privacy impact assessment, and DSAR for data subject access request. The plugin's cold-start-interview skill fills in these sections when it writes the profile.